`/draft [doc]` and `/memo` are student commands in Anthropic's Claude for Law School Clinics plugin. `/draft [doc]` writes jurisdiction-aware first drafts of documents such as asylum applications, eviction answers, protective orders and demand letters, and it does not produce final work product. `/memo` returns a case analysis scaffolded in IRAC form, with research gaps flagged. It builds the scaffold for the analysis and does not write the analysis itself.